Diminishing returns govern the effort lever in an eval-driven cost-reduction search for a Claude app. Each step down in Claude's effort level saves less cost than the step before it, and the variance of the results grows as the steps accumulate. Savings are therefore said to saturate stepwise. The shape comes from measurements on representative benchmark evals and is not tied to one Claude model version, so the actual sizes of the steps need measuring on the app's own eval. Effort cuts stop inside the eval's noise band.